In "The AI Investment Firm", Anthropic's guide, one trading and execution use case is investigating execution problems. The agent involved has read-only access to three kinds of material: logs, tick data and configuration. It comes into play when fills, latencies or P&L look wrong, at which point it gathers the evidence and ranks the likely causes.